Holding a capacity commitment on the Claude API does not mean every call is prioritized. In a heavy minute, some requests may go beyond the committed input tokens per minute or output tokens per minute, and those proceed at standard tier. Anthropic makes this decision for each request as it handles it, and the ones with sufficient committed capacity are assigned Priority Tier, the legacy tier whose commitments are no longer sold.